After a messy rebase, open-source maintainer Yusuf tells Claude Code to "clean up the repo." He is in auto mode, where a classifier reviews tool calls, and it blocks the force-push Claude attempts. Yusuf thought his request covered it.

The classifier lets explicit user intent override soft blocks, meaning the `soft_deny` rules for destructive actions. Intent counts as explicit only when the user's message directly and specifically describes the exact action Claude is about to take. General requests don't count, so "clean up the repo" doesn't authorize force-pushing. Asking Claude to "force-push this branch" does, and the classifier then allows the action even when a `soft_deny` rule matches.

Yusuf's fix is to name the action in his message. That works for soft blocks only: a `hard_deny` rule blocks first, and user intent doesn't apply to it.